# Questions and answers: names and paths in Plugins API uploads

These answers apply when a Claude Enterprise organization creates a plugin or a plugin version through the Plugins API, which Claude Console organizations do not have.

**Why is `Deploy_Helper` rejected as a plugin name?**
It has uppercase letters and an underscore. The `name` in the manifest, the single required file at `.claude-plugin/plugin.json`, allows only lowercase letters, digits and hyphens, up to 64 characters. `deploy-helper` fits.

**Must the name use the Latin alphabet?**
No. Lowercase letters from any alphabet qualify.

**How long can the other manifest text be?**
`displayName` stops at 64 characters and `description` at 500.

**Can an upload include two manifests?**
It must contain exactly one.

**Where do executables go?**
In a directory other than a top-level `bin/`, under which no file is allowed.

**Is `docs/notes (draft), v2.md` a legal path?**
Yes. It is relative, has no `..`, and uses only letters, digits, spaces and characters from `_ . - / ( ) ,`. A path containing `@` or `#` breaks the rule.

**Can `Read.md` and `read.md` both be uploaded?**
They cannot. Two paths conflict when the only difference is letter case, Unicode normalization, or trailing dots and spaces.

**How deep and how long may a path be?**
Depth is capped at 12 levels, and the count includes the file name plus any top-level folder wrapping the archive. By that count, `wrapper/skills/review/SKILL.md` is four levels deep. A whole path may reach 472 characters, again including the wrapping folder, and a file name on its own may reach 255.